Dana owns a small furniture shop and pays for ads on four different platforms. Every Monday she opens four dashboards, each with its own menus, and she would rather describe what she wants in ordinary sentences from one place.

Adspirer, also called Adspirer Ads Agent, is a plugin listed in the Claude marketplace for cross-platform ad management. It covers Google Ads, Meta Ads, TikTok Ads and LinkedIn Ads, and it lets a user manage advertising campaigns across those four platforms through natural language. Dana's accounts fall within that list, so she can handle them through one plugin by typing requests in plain words. A shop that advertised somewhere else would need to check that list first, since these four are the platforms the Adspirer listing names.